# Questions and answers: diagnostics that Claude for M365 sends to Anthropic

**What do the add-in's diagnostic traces, logs, and metrics contain in general?**
They contain counts, durations, error types, the Office API call that failed, the model, request IDs, the names of built-in tools, the Office app and its platform, and a session ID. Traces add the Office version, and they add the organization ID when the user has signed in with a Claude account.

**Do metrics say anything about the open file?**
They give two yes-or-no facts. One is whether the file is the sample file that opens when the add-in is installed, and the other is whether it is read-only.

**What is specific to Word?**
Metrics from Word include the file's Track Changes setting. They also name the kind of list edit Claude attempted, which is a new bulleted list, a new numbered list, or an item added to a list.

**What is specific to Outlook?**
Extra values appear when a user presses the button that opens or inserts an email draft written by Claude, provided the draft is not already saved in the mailbox. The metrics then report four things about the draft:

- the size of its HTML, as one of five ranges
- whether it has a table
- whether it has a bulleted or numbered list
- whether the add-in changed how its lines are written to fit Outlook's size limit

**Is there a metric for crashes?**
Yes. One metric counts the errors that the Claude for M365 add-in did not catch. It records the Office app and its platform and carries no identifiers.